Anthropic's Verification Portal handles three tasks for a company applying to be an Enterprise Frontier Safeguards (EFS) platform on Amazon Bedrock, that is, to offer EFS to its own end customers:

1. Signing in to the Anthropic organization that will hold the user profiles, which identify end customers to Anthropic.
2. Linking the AWS account and applying to be a platform.
3. Accepting the EFS terms for customer use.

The link in step 2 is not one the applicant can undo by itself.